When a scheduled job or automation in a Base44 app fails, a function call needs debugging, or the app shows errors, backend function logs and workflow run history are the evidence to examine. Troubleshooting production issues from those two records is the job of `base44-troubleshooter`, one of five skills in the Base44 plugin listed in the Claude plugin marketplace.